Nine tools are available to Claude when it works with Bitsight data through the Bitsight plugin in the Claude marketplace. Two begin with `invoke_` (`invoke_query_api` and `invoke_mutate_api`), two with `list_` (`list_apis` and `list_api_groups`), and two with `search_` (`search_kb` and `search_apis`). The remaining three are `read_api_schema`, `resolve_term`, and `submit_api_advice`. Together they form the tool set of the Bitsight MCP server.